The Outlook manifest of the Claude Office add-in is a separate file from the manifest that Excel, Word and PowerPoint share. In Anthropic's claude-for-msft-365-install plugin, `build-manifest.mjs` writes it only when run with the `outlook` host argument. As a result, a deployment for Excel and PowerPoint without Outlook requires removing nothing from `manifest.xml`. The admin just does not generate the Outlook file.